Ingrid manages Claude Code settings for her platform team. She has carefully listed which shell commands Claude may run and which are forbidden. Now developers have begun asking Claude to watch logs in the background, and she wonders whether those background commands slip past her lists.

They don't. Background watching is done by the Monitor tool, and when Monitor runs a command it follows the same permission rules as Bash. The `allow` and `deny` patterns she wrote for Bash, such as a deny rule on `Bash(rm *)`, apply to it too.

Auto mode, where a classifier reviews actions, adds one detail. While it is active, Claude Code sets aside allow rules that name `Monitor` itself, together with the other broad allow rules it drops. The classifier then reviews Monitor commands just as it reviews Bash commands.